Some findings in an internal investigation turn on which person's account is believed. Witnesses in that position are the only ones whose credibility the investigation memo evaluates, and the template's word for their credibility is "determinative". The evaluation stands apart from the other parts of the memo under its own heading, Credibility Assessment. This scoping rule appears in the memo template of the internal-investigation skill, in the employment-legal plugin of Anthropic's claude-for-legal GitHub repository.